**Q: Experienced Claude Code user here. I thought `EnterWorktree` had no matching way out, and that the Agent tool had lost its model option. Still true?**

Claude Code 2.1.72, released March 10, 2026, changed both of those.

For worktrees, it added the `ExitWorktree` tool, whose job is to leave a session started with `EnterWorktree`. The two tools form the pair you were missing.

For agents, it restored the `model` parameter on the Agent tool. That parameter provides per-invocation model overrides, meaning the model can be chosen for one particular call of the tool. The release described this as a restoration rather than a new feature, which fits your memory of the option being gone.